An insurance-quote drafting tool calls two Claude models. Anthropic has given the company extra time to split traffic for one of them, and the lead developer reads that as extra time for both.

The later date applies to that specific model only. On Claude Platform's path where end customers apply to Anthropic for zero data retention (ZDR), traffic is separated into a workspace with ZDR and a workspace with 30-day retention. A model with a later date must have its traffic separated by that date instead. To use that model with ZDR before the date, the company accepts the Platform Zero Data Retention terms. If the second model is also covered by those terms, its traffic has to be separated before anyone accepts, since accepting turns on ZDR access in every workspace without 30-day retention.